An organization that already holds an Anthropic commitment can apply it to products such as Gamma, whose Claude Marketplace listing states this option. The condition is that the commitment already exists. The Claude Marketplace is the channel through which Gamma, an AI content creation platform for presentations, documents and websites, is offered for purchase.